# Design note: cost and capacity for a move from Claude Opus 4.8 to Claude Fable 5.2

**Scope.** A Messages API service is switching from `claude-opus-4-8` to `claude-fable-5-2`. Every step of the Claude Opus 5 to Claude Fable 5.2 migration applies to it, with `claude-opus-4-8` as the ID being replaced. This note adds the items specific to Claude Opus 4.8 that affect spend and capacity.

**Output tokens.** Calls that omit `thinking` ran without thinking on Claude Opus 4.8. On Claude Fable 5.2 the same calls use adaptive thinking, and those tokens are charged as output. They also count toward `max_tokens`, so that limit needs review, and `effort` should come down on routes that need less reasoning.

**Effort.** The `effort` parameter sets how deeply the model thinks. A level tuned for Claude Opus 4.8 should not be copied over. Run a new effort sweep, comparing the levels on the team's own evals.

**Prompt caching.** Claude Opus 4.8 needs at least 1,024 tokens to cache a prompt, and Claude Fable 5.2 needs 512. A 700-token prompt that was too short before can now create a cache entry without any code change.

**Priority Tier.** Claude Opus 4.8 supports it and Claude Fable 5.2 does not. An organization holding a Priority Tier commitment has to plan capacity separately.

**Fast mode.** Claude Fable 5.2 offers fast mode in Messages API requests as an opt-in. Requests without `speed: "fast"` need no change. Requests with it can run in fast mode at fast mode prices, so drop `speed` if that is unwanted. Claude Opus 4.8 has no fast mode and returns an error for `speed: "fast"`.